An interior-design planner lets clients duplicate a project chat to compare a budget layout against a premium one. The developer's first attempt rewrites the copy's system prompt, and the copy begins failing with 400 errors on Claude Sonnet 5.5 through the Claude API.

Claude Sonnet 5.5 has preserved thinking, so altering anything earlier can invalidate the thinking after it and fail the prefix check. A fork leaves the shared history untouched and puts the branch's instruction in its first new user message. On a model that accepts system messages, the instruction can go in one after that user message:

```json
{ "role": "system", "content": "Plan the premium layout." }
```

Carrying the reasoning into another client's chat won't work, because thinking can't move to a conversation with a different history. Such a conversation should start from a summary.